A kept copy isn't automatically a readable one. After a Claude Platform on AWS organization gets access to the Enterprise Frontier Safeguards (EFS) beta, its data-retaining workspaces may hold copies of API requests and responses that the customer's team can open in just two cases. In one, Anthropic has flagged the copy for the team's review. In the other, the team has connected **Safety Case and Transcript storage**.